Anthropic's Privacy Policy describes how Anthropic collects, uses and shares personal information when it acts as a data controller in providing the Claude services to an organization. The policy has a limit that matters on Team and Enterprise plans: it does not apply to use of the Claude for Work plan where Anthropic acts as the data processor.